# Peer review of a draft runbook: "revoke first, then retry"

A colleague drafted three runbook lines for a Claude Enterprise MCP tunnel. Each one revokes something at the wrong moment. An Owner, below, means an Owner or Primary Owner in claude.ai, and CA means certificate authority.

> Draft: "On `the CA that you supply is not usable`, add a new CA, then clean up."

**Comment.** Start with the rest of the message, which names the requirement to meet. On Helm, the setup log is here:

```bash
kubectl -n mcp-tunnel logs job/mcp-tunnel-setup
```

If a new CA is needed and no install uses the one that setup refused, the order is the reverse of the draft's. An Owner revokes the refused CA first, because a tunnel holds two CAs at most.

> Draft: "Always revoke the refused CA."

**Comment.** There is an exception. When the CA can't issue a server certificate for its full 90 days and it's the CA in use, revoke nothing at this point and replace your own CA. For any other case, the new CA is added to the tunnel before you supply it. Add a line for first installs too: repeat **Your own CA** in the Helm or Docker Compose certificate setup with the new CA.

> Draft: "On `HTTP 401 Unauthorized` in the tunnel client's log, revoke the stored key."

**Comment.** Check the token's status on the tunnel's page, then replace the connect token. If someone stored a setup token or another kind of key, it's still valid and should be revoked, but only after a check for other uses. Revoking it cuts off everything else that relies on it.

State the scope as well: research preview tunnels follow these steps only on release 3.0.0 or later.